Creating a REST-to-GraphQL integration, or modifying one that already exists, is work for which an AI coding agent can consult the official Apollo Connectors specification. The agent gets that specification through the Connectors Spec tool, named ApolloConnectorsSpec. Apollo GraphOS Tools, a hosted MCP server, provides it next to its two documentation tools, ApolloDocsSearch and ApolloDocsRead.